A head of protein engineering has to describe in writing what her team will do with a model before the team starts, and she would like a draft to work from. The Binder Gauntlet guide, in Anthropic's GitHub repository anthropics/life-sciences, supplies one in the file `binder-gauntlet/DECLARED-USE-CASE.md`. It holds a template statement titled "computational design and in-silico screening of protein binders". A declared use case is the organisation's own statement of the work it will do under the program.

She cannot paste the text unchanged. The file says the program reviews an organisation's traffic against its declared use case, so the statement has to be accurate for her organisation. She rewrites the bracketed parts, such as the department name and the number of staff, and follows the file's instruction: "do not widen it to cover work you are not doing."